**How an agent decides whether to use a skill**

When a user types "Roll a d20", the agent has to judge whether one of its Agent Skills applies. It makes that decision from text the skill's author wrote about when the skill should be used. For the `roll-dice` skill, that text includes "Use when asked to roll a die (d6, d20, etc.), roll dice, or generate a random dice roll." An author puts this guidance in the frontmatter at the top of the skill's `SKILL.md` file, in the `description` field.